**Q: Claude for Manufacturing, `daily-production-report` skill: which scheduling work will it attempt, and which is off limits?**

The skill's `reschedule-scope.md` file draws the line for its reschedule proposal, the suggested schedule move it drafts for a scheduler.

Four things are out of scope: re-optimising the day, sequencing every job across every cell, balancing load across the plant, and anything presented as optimal.

Four things are in scope: one or two specific moves, moving one job and tracing what that displaces, naming what still misses its date after the move, and something presented as checked, with the checks listed.

Asking which jobs get pushed if one job changes cells fits within those limits. Asking for the whole day to be resequenced does not.